**Who do I talk to when rephrasing fails? Claude API, request declined before and after the rewrite.**

Contact Anthropic support, and put the request ID in your message. That's the next step once a reworded request is still declined. Instructions for getting support are at https://support.claude.com/en/articles/9015913-how-to-get-support.

If the request belongs to a longer conversation, check one thing first: a conversation that still holds an earlier declined turn keeps getting refusals from the same model, so rewording only the newest message may not be enough. Logging `stop_details.category` and `model` for each refusal also helps you see which prompts and models are involved.